**Cross-conversation replay of `thinking` blocks**

Cross-conversation replay means sending a `thinking` block produced in one Claude API conversation as part of another conversation's history. On models with preserved thinking, such as Claude Fable 5.2 and Claude Haiku 5.5, a block's `signature` records the `system` prompt, the set of `tools` and every message that came before the block, so the block belongs to the conversation that produced it. A preserved thinking audit asks whether such a replay can ever happen. The usual routes are shared session keys and multiplexed users.